A technology lead at a bank is evaluating whether to let an agent fill in pitch templates. Before approving a trial, he asks what the agent is told to verify between finishing the slides and handing them to a banker.

The pitch-deck skill in Anthropic's anthropics/financial-services repository answers with a Final Quality Checklist, to be verified before the populated PowerPoint template is delivered. It has five parts:

- **Data Accuracy** covers figures, calculations, dates and names.
- **Content Mapping** covers whether every template section is filled and whether citations and footnotes are complete.
- **Formatting** covers contrast, tables, charts, bullets, font sizes and slide boundaries.
- **Template Compliance** covers instruction boxes, template style and the logo.
- **Final Step** recommends that the user validate the deck in Microsoft PowerPoint before distribution.

The repository states that its agents draft work product for review by a qualified professional and that every output is staged for human sign-off.